Thirty Zoom Phone APIs are associated with the classic OAuth permission `phone:read`, among them Get user's call logs, Get user's voicemails and Get SMS by message ID. Each of the 30 is listed again under a broader scope, which also carries many read APIs at the account level. According to the Classic OAuth Scopes reference in the partner-built Zoom plugin (anthropics/knowledge-work-plugins on GitHub), that broader scope is `phone:read:admin`.